Policy writers at a cruise line like long explanations, and some refusal messages run to several paragraphs. The developer of the service that screens crew requests to Claude fears that an overlong message could void the block.

It can't. In Inference hooks, which only Claude Enterprise organizations have, a deny from the AI security server survives formatting problems in its optional fields:

| Field | Limit | When the limit is broken |
| --- | --- | --- |
| `deny_reason` | 500 characters | Truncated |
| `reference_id` | 50 characters from `[A-Za-z0-9._:/-]` | Dropped silently |

Either field may also be `null`, and `action` is honored in every one of these cases. Something is still lost: the user reads a cut-off message, and a dropped ID is missing from the denial's record without any warning. An ID such as `rule#7` is malformed, while `rule:7` fits.